**Registered CA certificate (MCP tunnels on Claude Platform).** For this research-preview feature, which links a workspace to private Model Context Protocol (MCP) servers, the certificate authority (CA) certificate decides when traffic can start. Anthropic does not connect to a tunnel until one has been registered for it. As a result, payloads are always encrypted as they pass over Cloudflare's network, where the tunnel transport runs. The encryption hides payloads only: connection metadata still reaches Cloudflare.